The owner of a bike repair shop rings up sales on Square and wants help deciding which tubes and chains to reorder. He has connected nothing else and wonders whether that is enough. For the `restock` skill in Anthropic's Small Business plugin, it is. The skill, which turns actual sales into a reorder decision, runs on Shopify, on Square, or on an uploaded CSV of sales and stock. Other tools deepen it: QuickBooks, Gmail or M365, Calendar, and NetSuite. Even with no sales system connected, he could upload a sales CSV plus a stock count, which the skill treats as a fully supported input, including counts taken on a clipboard. Velocity, stockout dates, reorder sizing, the purchase order and the vendor email come out the same way, and the books entry becomes an import file.